`PreSkillShellCommand` and `Interrupt` are two hook events of the Claude Agent SDK for TypeScript that arrived in separate releases. `PreSkillShellCommand` was added in version 0.3.332 together with its input and output types. `Interrupt` followed in version 0.3.335, and the type added with it is `InterruptHookInput`. An app needs at least those SDK versions to use each event.